# Ownership and deletion in Claude Tag

Claude Tag runs Claude inside a Slack workspace that is paired with a Claude organization. What survives when that workspace is disconnected follows largely from who owns each piece: the workspace, the organization or an individual member.

**The workspace's data is deleted.** Anthropic removes its sessions and transcripts, and that includes the conversations members had with Claude by direct message in that workspace. Memory goes at the channel, workspace and direct-message levels. Channel routines, artifacts published from the channels, scopes with their instructions and bundle bindings, and the links between members' Slack and Claude accounts are removed as well. The process starts at confirmation, finishes in the background and is irreversible.

**The organization keeps its bundles.** A bundle belongs to the Claude organization and not to any workspace, so it can still be added to other workspaces and channels. Only its bindings to the deleted workspace and that workspace's channels disappear.

**Members keep their personal routines.** A routine that a person set up in a one-to-one direct message with Claude belongs to that person's account and continues to run. A routine set up in one of the workspace's channels does not survive.

**Direct messages last a little longer than channels.** One-to-one direct messages from members with a connected Claude account run on the member's own account. They work until the deletion removes that member's account link. A member who reconnects their account afterward can send direct messages again while the Slack app stays installed.

Disconnecting is not the only trigger. Uninstalling the Claude app from the workspace in Slack deletes the same data whether or not the workspace was disconnected first, with an exception on Slack Enterprise Grid.